**Q: Ran the same prompt on Claude Fable 5.2 at different effort levels and the replies came out nearly the same size. How do I actually control length?**

Through the prompt. On Claude Fable 5.2 and Claude Mythos 5.2, the effort parameter barely moves the length of the reply, so what you observed is normal. Effort on these models is the main control for thinking depth, latency and cost. Reply length and tone respond to instructions instead: ask for a two-sentence answer, a detailed walkthrough, or a more casual voice in the prompt itself. Choose the effort level from your evals of quality and cost, and write the prompt for the size and style of answer you want.